To learn that a Zoom recording can be downloaded, an integration looks for one particular webhook event among the seven recording events. The webhooks reference in the partner-built Zoom plugin for Claude, stored in anthropics/knowledge-work-plugins, attaches that meaning to a single name. The event that signals a recording is ready for download is `recording.completed`.